Sorting invoices, receipts and other financial mail in Gmail can be automated by tagging each such message with one label. In the anthropics/claude-agent-sdk-demos repository, the email-agent demo includes a Python script that does this job: it identifies accounting-related emails, creates a green 'finance' label, and attaches the label to every match. That script is called the Accounting Email Listener.